**`--permission-prompt-tool`: what a missing tool does to the run**

When `--permission-prompt-tool` names an MCP tool that Claude Code can't find among the connected tools, the prompt is still sent. The failure comes later: the non-interactive run, such as one started with `claude -p`, exits on the first tool call with the error `MCP tool <name> (passed via --permission-prompt-tool) not found` and exit code 1. As a result, the request was made but the run produces no answer.